Mei leads an engineering group at a robotics firm. When her cleanup script modifies a Claude API key, she wants it to print who created the key and which workspace it is scoped to, so that she can notify the right teammate.

The `APIKey` object returned by the Claude API's Update API Key endpoint, `POST /v1/organizations/api_keys/{api_key_id}`, carries that information. This excerpt comes from Anthropic's example response:

```json
{
  "created_by": {"id": "user_01WxYzAbCdEfGhJkMnPqRsTu", "type": "user"},
  "key_type": "user",
  "principal": {"type": "user_actor", "user_id": "user_01WxYzAbCdEfGhJkMnPqRsTu"},
  "scope": {"type": "workspace", "workspace_id": "wrkspc_01AbCdEfGhJkLmNpQrStUvWx"}
}
```

In the example, `created_by` holds an `id` with the prefix `user_` and the type `"user"`, and `key_type` is `"user"`. The `principal` object has the type `"user_actor"` and a `user_id`. The `scope` object has the type `"workspace"` and a `workspace_id` beginning with `wrkspc_`. Her script can print `created_by.id` and `scope.workspace_id`.